Kofi, a lab manager, is clearing out his Claude conversation list and hesitates over one in which Claude processed instrument logs remotely. He also has a nightly automated report and older Cowork work on his laptop that he doesn't want to lose.

The unified Claude experience on Team plans draws the line by origin. When a chat is deleted, the cloud sessions that Claude started in it are deleted too, including their transcripts. Three things aren't deleted with a chat: Cowork cloud sessions that a member starts directly, scheduled tasks and their runs, and Cowork history on a member's computer. His nightly report and laptop history fall in that group.

There is one exception to check. If Kofi continued a Cowork task in a chat, deleting that chat can also delete the task.